`memory/glossary.md` is the full glossary in the memory-management skill of Anthropic's productivity plugin (repository anthropics/knowledge-work-plugins). The skill describes it as the "Complete decoder ring - everyone, every term", a reference for translating workplace shorthand into its meaning. It is searched when something isn't in `CLAUDE.md`, the smaller working-memory file known as the hot cache. The glossary can grow indefinitely.